**Q: Suppose the analytics platform accepts most of a household but refuses a single account. Do I lose the analytics for everything?**

Not necessarily. When the portfolio analytics platform (for example BlackRock Advisor Center) rejects one account rather than the whole household, the /pre-meeting skill of Claude for Financial Advisors has Claude offer to leave that account out and analyze the rest. The total is visibly adjusted, which is the same choice offered for a position that the security search couldn't resolve. Whether to take the offer is the advisor's call. Claude is told never to reshape the account itself to get it accepted.